When a Kubernetes container's memory limit sits below its service's documented working set, the limit should go up, and `requests.memory` must stay at or below whatever the new limit is. In the sample scenario, checkout-svc has a working set of ~400Mi once its pricing cache warms, and 512Mi is given as the standard next tier for the limit. These instructions are triage steps 3 and 4 of "Runbook: OOMKilled / OutOfMemoryError", example data for the Claude Managed Agents cookbooks in Anthropic's claude-cookbooks repository.